Before approving a repair window, the product owner of a music-licensing search agent asks what customers will lose. The agent runs on self-hosted Claude Managed Agents, and its sandbox chart must be reinstalled because Google Kubernetes Engine (GKE) removed Agent Sandbox `v1alpha1` before the environment was switched.

Helm's release history is erased. Sandboxes, volumes, and network policies are kept. The visible cost is an interruption: no session receives a sandbox until the reinstall completes.

Preparation is a small edit to the sandbox values file, `cma-values.yaml`. Take out `gke.sandboxAPIVersion` if it was set. Confirm that any `image.tag` or `image.references` matches the release that the server runs.

The engineer had hoped to adjust the `egress` settings in the same change. That has to wait: every other `egress` and `gke` value stays as it is, because a reinstall does not remove old policies.